SEP-1034, the Model Context Protocol (MCP) proposal created on 2025-07-22 and now Final, addresses a usability gap in elicitation, the feature through which tools request information from users on demand. At the time, only BooleanSchema supported default values. Servers therefore had no way to supply sensible defaults for text inputs, numbers or enum selections. Users had to type obvious information by hand even when it could have been pre-populated, which added overhead and made interactions less natural.